"Want me to draft a full response to the customer?" is one of four follow-up offers that Claude is instructed to make once a triage has been presented. The other three propose searching for more context, checking the tracker to see whether the problem is a known bug, and packaging an escalation with /customer-escalation. These offers form the sixth and final step, "Offer Next Steps," of the ticket-triage skill in Anthropic's customer-support plugin.